**Q: Does my agent need special tools or a prompt that lists each skill before it can use the skills in a mounted repo?**

No. In Claude Managed Agents, the standard toolset (`agent_toolset_20260401`) and a general-purpose system prompt are sufficient. This Python SDK example, where `client` is `anthropic.Anthropic()`, never references a skill:

```python
reviewer = client.beta.agents.create(
    name="cookbook_reviewer",
    model={"id": "claude-sonnet-5-5"},
    system="You review notebooks in the repository mounted under /workspace. "
    "When the repository provides a process for a task, follow it.",
    tools=[{"type": "agent_toolset_20260401"}],
    betas=["managed-agents-2026-04-01"],
)
```

The skills come from the repository. When a session on an Anthropic-hosted `anthropic_cloud` environment mounts a GitHub repository, each skill's name, description and path from the root `.claude/skills/` directory is injected into this agent's system prompt. Self-hosted sandboxes don't support this discovery.